An ID prefix tells you which kind of Claude project you are looking at and which analytics endpoint reports it. `claude_proj_` marks a classic project, a bundle of chats, and its usage comes from `/v1/organizations/analytics/apps/chat/projects`. `chan_` marks a project that is a single ongoing conversation, where Claude coordinates related work and opens a thread per task. That second kind belongs to the new projects experience, which the Claude Enterprise Analytics API reports at `/v1/organizations/analytics/projects`.